**Our Inference hooks breaker tripped, and the per-request hook events vanished from the audit log. Were requests blocked during that time, and is logging broken?**

Logging is working as designed. While the Inference hooks circuit breaker is tripped, meaning inspection is suspended after calls to your endpoint crossed a failure threshold, the Compliance API feed (`GET /v1/compliance/activities`) records no per-request Inference hooks activities. Whether requests were blocked depends on your organization's failure handling setting. Under fail open, they were allowed through without inspection. Under fail closed, they were rejected. A quiet stretch in the feed after an `inference_hooks_circuit_breaker_tripped` activity therefore doesn't mean that traffic was inspected and found clean.